**What does "Chat conversation not found" mean in the Compliance API?**

*I have a stored chat ID and the read fails with this:*

```text
Chat conversation not found: 'claude_chat_01H5CWunD7RpVJ5bHa8RCkja'
```

This 404 `not_found_error` means the ID matches no chat readable through the Compliance API. Three causes are possible: an earlier Compliance API call hard-deleted the chat, your organization's retention policy removed it, or it belongs to an organization your key cannot read.

Verify the ID in the Activity Feed (`GET /v1/compliance/activities`) by finding a recent `claude_chat_created` or `claude_chat_viewed` activity for it. When a recent activity confirms the ID and the read keeps failing, the chat is either hard-deleted, by the API or by retention expiry, or held by an organization outside your key's scope.